**What to call at shutdown or logout in a Zoom React Native app**

Two events mark the end of the Zoom Meeting SDK lifecycle in a React Native app: the app shutting down and the user logging out. For both, the partner-built Zoom plugin for Claude (in anthropics/knowledge-work-plugins) recommends the same call, which closes a flow that began with `ZoomSDKProvider` and `initSDK`. The call to make at either moment is `cleanup()`.